Amazon Bedrock is an exception to the standard Verification Portal steps for linking a cloud account when the goal is Enterprise Frontier Safeguards (EFS) or zero data retention (ZDR). The link is started from AWS in those cases. EFS on Bedrock has its own setup procedure, and ZDR for your end customers has a separate one. For ZDR that covers your company's own use, the way to begin is to ask your Anthropic account team.